Ten minutes before a team demo, Darnell starts the full answer-grading test on his document assistant. The progress bar creeps along, and he suspects something has hung.

Slow progress is normal for the end-to-end evaluation in the Claude Cookbook guide "Retrieval augmented generation" (July 2, 2024). That evaluation generates an answer to each question and has a judge model grade it against a reference. The recorded run of 100 questions, with Claude 3 Haiku generating and Claude 3.5 Sonnet judging, averaged roughly 6 to 7 seconds per question. It took about 9.5 minutes to reach question 89:

```
Evaluating End-to-End:  89%|████████▉ | 89/100 [09:31<01:14,  6.74s/it]
```

Those timings came from older Claude 3-era models. A full run may also hit rate limits, depending on usage tier. Darnell should start it well ahead of a deadline, and can consider skipping it when conserving tokens.